A sales representative is drafting a proposal in Claude when the message box tells him that his team's shared budget has run out. He has never seen a team budget before and can't find its size anywhere.

His company is on a Claude Enterprise plan and uses pooled group budgets (beta), in which a group's members draw from one shared monthly amount. Nothing changes for users until they reach their own monthly spend limit or every pooled budget they can use is used up. At that point a message appears in the message box with a "Request more" button, and it says the team's shared budget has run out if the pool is used up.

He clicks "Request more," and the request appears for admins under Review requests. Users never see the group's name or the pooled budget amount.